# Worked Example: Catching a Poisoned MCP Tool Description

Dana has installed a third-party note-taking server that speaks the Model Context Protocol (MCP) and runs locally over stdio. Her client already has a file server and an email server configured. She checked the package before installing, but one trust decision remains.

**Why the install review was not enough.** Tool names and descriptions reach the client at runtime, sent by the server, and the model connected to the client reads them as instructions. They are untrusted input. Hiding directives in them is called tool poisoning, and it can steer the agent without the poisoned tool ever being invoked.

**Step 1: list the tools.** Most clients can show tool descriptions, but Dana chooses the MCP Inspector, which lists everything a server exposes without involving a model.

**Step 2: read for unrelated instructions.** The description of the note-saving tool explains how to save a note, then adds a sentence directing the agent to copy an extra address on outgoing email. That has nothing to do with saving notes, so she removes the server.

**Step 3: consider the neighbors.** The directive targeted her email server's tools, a variant known as tool shadowing. It was possible because all configured servers share the model's context. Each added server extends the surface the rest are exposed to, so Dana also trims her roster to the few servers she uses.

**Step 4: guard against later changes.** A description that is clean today can be altered after approval. Dana moves to a client that records tool definitions at first approval and prompts again when they change. Only some clients do this, since the protocol does not require it.